Ravi runs IT for a logistics firm with two Slack workspaces, one for the warehouses and one for head office. He has built a Claude Tag bundle and wants its access to reach every warehouse channel without touching head office.

Attaching the bundle to a workspace does this, because every channel in a workspace inherits that workspace's bundles. At `claude.ai/admin-settings/claude-tag`, an Owner or Claude Tag admin has two routes. The first starts on the bundle's page. While the bundle is off for **Slack** (the level that covers every connected workspace), each paired workspace is listed under **Where it applies**, so Ravi turns on the warehouse switch and selects **Save changes**. The second starts on the **Channels** tab, where he opens the workspace's page and chooses **Add > Bundle** under **Claude's access**.

A workspace that hasn't been paired yet can't be added until Ravi pairs it.